An agentic system for software engineering has to plan, break goals into subgoals, reflect on failure and refine tasks while acting. It also needs memory over both the short and long term, plus the ability to retrieve information and use tools. This list came from Eno Reyes, CTO of Factory, who framed the company's aim as modeling human cognition. In the case study Anthropic published on Factory's use of the Claude 3 models, he credited Anthropic and Claude with consistently delivering what the company needed.